**Q: How many charts does the initiating-coverage skill expect from its chart generation step?**

Between 25 and 35. In Anthropic's anthropics/financial-services repository, the equity-research plugin's initiating-coverage skill has a workflow called Task 4 (Chart Generation), and it divides that range into two groups. Twenty-five charts are required, and the workflow says to create all of them. On top of those, it allows anywhere from 0 to 10 optional charts, which are added for greater visual density and storytelling in the report. Skipping every optional chart leaves a set of 25, adding at least one brings the total to between 26 and 35, and adding all ten reaches the maximum of 35.